A WooCommerce store owner who wants to know the points at which shoppers drop off can have the store audited from its URL. The Claude marketplace lists a plugin for this job under the name WooCommerce Sales & CRO - Automations.app. Its listing refers to the platform by the short name Woo and describes the audit as a way of locating those drop-off points.